Quillit, Civicom's research product that uses Claude, serves qualitative market researchers who want to understand the "why's" in business and consumer behavior. According to Anthropic's case study on Quillit, these researchers work through five stages: pre-research, respondent recruitment, data collection, analysis and reporting. Quillit aimed to streamline that entire process while maintaining high standards for data privacy and security.